**Got "No frontmatter block found" on one of my Claude Code plugin's command files. Is that fatal?**

By default, no. `No frontmatter block found` is a warning, and it fails validation only when you run `claude plugin validate` with `--strict`.

The message means a skill, agent, or command file lacks YAML frontmatter, the metadata block placed between `---` delimiters. A related message, `YAML frontmatter failed to parse: <error>`, appears when the frontmatter is invalid YAML. Both are reported when you validate a plugin directory.

To clear the first, add a frontmatter block between `---` lines. To clear the second, correct the YAML inside the existing block, then validate again.